**Q: I'm new to Claude Tag. A friend at another company uses a command I'm not sure we have. How do I find out which ones work for us?**

Ask Claude directly in Slack:

```text
@Claude !help
```

Claude answers with the commands it understands in your workspace. Your list and your friend's may not match, because a command can be enabled for some workspaces and left off for others. That makes the `!help` reply the list to rely on for where you work. Send `!help` with nothing after it; if you add more words, Claude Tag treats the message as an ordinary prompt and not as the command.